**Why runner configuration has to match**

A Claude Code cloud session that starts on one self-hosted runner may continue on another after it resumes or is put back in the queue. For that reason, Amazon Bedrock or Google Cloud's Agent Platform settings applied to only some runners are not enough; all runners serving the same sessions should carry identical configuration. The cause is the routing target: sessions go to the self-hosted environment as a whole rather than to an individual runner. This applies to Team and Enterprise plans, where the feature is in public beta.